**My views fell off and a simple report won't tell me why. Does Windsor.ai for YouTube & Video have anything for deeper digging?**

For that kind of question the plugin includes `video-analyst`, a YouTube analyst for Windsor.ai meant for multi-step work on your YouTube channels. Diagnosing a drop in views or watch time is one of its intended uses. Another is finding which topics, formats and traffic sources drive growth. It ships in Windsor.ai for YouTube & Video, the read-only Claude marketplace plugin made by Windsor.ai, next to the `/channel-report` command, which gives a summary of views, watch time, subscriber changes and top videos.